Version numbers repeat across families on Claude Platform on AWS. Version 5.6 exists for Opus and Sonnet, 5.5 for Opus, Sonnet and Haiku, and 5 for Fable, Opus and Sonnet. Opus and Sonnet both have a 4.6, while 4.5 exists for Haiku and, deprecated, for Opus. Versions 5.2 and 5.1 belong only to Fable, and 4.8 and 4.7 only to Opus. Together these make up the four families on offer: Claude Fable, Claude Opus, Claude Sonnet and Claude Haiku.